**`PresentationExtension` and the domain-neutral core**

`PresentationExtension` is the means by which a vertical adds UI in the anthropics/commerce-agents repository. The core stays domain-neutral, and a vertical keeps everything else to itself. A companion design rule in the repository's CLAUDE.md says that each mechanism is defined once, either in `commerce_common` or in a role core, and is shared by all three paths: the Messages API, the Claude Agent SDK and Managed Agents.